**Operator-only authentication turned off: the gain and the cost**

Operator-only authentication, the Linked billing default that lets your operator service account bill customers without their tokens, can be turned off once every customer's requests use their own access token. The gain: only a customer's token can bill them, so a bug naming the wrong user profile can't bill the wrong customer. The cost: everything depends on refreshes. A lost refresh token means no billing for that customer until they link again. Turning off **Offline access**, clearing the default workspace, or anything else that stops refreshes makes all customers' requests fail as tokens expire. Claude Platform OAuth is a Beta Service.